**CRED's adoption of Claude, stage by stage**

Anthropic's customer story on CRED, an Indian fintech company, describes the company's use of Claude along two tracks, models and tools, without giving dates for the stages.

**Models**

1. *Selection.* An evaluation process led CRED to pick Anthropic's Claude models over alternatives, "for their performance in programming-related tasks," according to the team.
2. *First inflection point.* The release of Claude Sonnet 3.7 significantly improved instruction handling and reasoning capabilities.
3. *Second inflection point.* The launch of Claude Sonnet 4.0 delivered the performance CRED needed. The team credited that model's enhanced ability to follow instructions and act with precision for broader adoption and deeper usage.

**Tools**

1. *API.* CRED saw early success using the Claude API to help automate parts of its design automation suite.
2. *Claude Code.* The team then tested and implemented Claude Code, Anthropic's command line tool for delegating coding tasks directly from the terminal.

**Reported results**

The story lists 2x faster execution speed for delivering features and fixes, a 10% increase in test coverage across existing codebases, greater testing and observability coverage, and independent end-to-end delivery of previously lower-priority initiatives.

**Plans at the time of the story**

1. *Agentic execution.* CRED's next goal was for developers to focus primarily on reviewing pull requests while Claude Code took on the bulk of coding and testing.
2. *Repository-level knowledge indexing.* The roadmap included indexing so that the system could understand the context of complex, multi-repository environments.
3. *Cross-repository changes.* The ultimate vision was for Claude Code to make coordinated changes across multiple repositories written in different programming languages.